# Questions about reaching colleagues with a Claude plugin

**What are my options inside my own organization?**
On a Team or Enterprise plan, there are two for a plugin you created or uploaded. You can give it to particular people yourself with **Share**, or you can publish it to your organization's library. In the library, an Owner decides who can find and install it.

**Can I pick "everyone" in the share dialog?**
No such choice exists. **Share** reaches only members of your organization and has no setting that covers all of them at once. **Publish to org** is the way to reach the whole organization.

**Can I paste the plugin's link in a company-wide message instead?**
That depends on whether the plugin is published. **Copy link** in the share dialog ordinarily gives a link to the plugin's page that opens only for people you have shared it with, so other colleagues can't use it. If a published copy is available to everyone in your organization, **Copy link** points to that copy instead, and anyone in the organization can open it.

**After I share directly, do people get my updates?**
People who have the plugin turned on receive your new version wherever they use Claude, and that includes chat on the web.

**Could an update interrupt them?**
It can. A new version may turn the plugin off for the people you shared it with. Adding a hook is one change that can do this. They can turn the plugin back on.